find-agent-tools is a skill included in the KitScout plugin on the Claude Marketplace. Its description names three situations for using it. In the first, the user asks which tool, MCP server, Agent Skill or Claude Code plugin to use for a product or task. In the second, the user wants to connect an app to their agent. In the third, the user is about to install a tool found on the web.